**Q: Newbie here! My middleware entry is just `{"model": ...}`. I figured no `speed` means normal speed. Anything wrong with that?**

A: There is, if your requests use fast mode. In client-side fallback, where the Claude SDK's middleware resends a refused request to another model, an entry that omits `speed` retries at `"fast"`. A fallback model with no fast mode rejects that retry with a 400 error, so the refusal turns into a failure.

Set the entry's `speed` to `null`, which Python spells `None`. That strips `speed` from the retry, and it goes out at standard speed:

```python
from anthropic import Anthropic, BetaRefusalFallbackMiddleware

client = Anthropic(
    middleware=[
        BetaRefusalFallbackMiddleware([{"model": "claude-opus-4-8", "speed": None}]),
    ],
)
```

Do this on every entry, and use `null` there instead of `"standard"`.